Cutting spend is the whole aim for the team behind a product-description generator, so a round whose cost cell reads `$0.00` briefly looks like a triumph.

The `/claude-api hillclimb` workflow, which improves a Claude app through repeated eval rounds, treats that value as a runner bug and not as a result. The same verdict applies to a latency of `0.0s`, and to result rows that lack the `usage` or `latency_s` fields those columns rest on.

The next step is to open the round's `results.jsonl` and check whether each row carries `usage` and `latency_s`. The fault lies in the runner, the program that executes the eval cases and writes those rows, so that is what needs repair. The zero should not be passed along as a saving, and the round's row needs checking again before the report is shared.